Nadia has inherited a memory store from a consultant, and one onboarding document in it was created outside her Terraform configuration. She wants Terraform to manage that existing document instead of creating a duplicate.

The Anthropic Terraform provider supports import for `anthropic_beta_bedrock_memory`, its resource for a text document at a path inside a memory store. The import ID has two parts joined by a slash: the memory store's ID (`memstore_...`) first, then the memory's own ID (`mem_...`). With the `terraform import` command, the form is:

```shell
terraform import anthropic_beta_bedrock_memory.example_beta_bedrock_memory '<memory_store_id>/<memory_id>'
```

Nadia replaces `example_beta_bedrock_memory` with the name of her resource block and fills in both IDs. The document's path is not part of the import ID.